**I'm new to this and a bit nervous about pushing a messy list into my account. My understanding is that when I give Claude prospects through the FINNY connector, nothing goes in until I say so. Have I got that right?**

That's right, according to the FINNY connector's listing in the Claude marketplace. The connector lets you upload prospects to FINNY, and the listing says that Claude previews the list first. The preview shows which rows FINNY can use and which rows it can't, so you see the unusable entries before deciding. On the timing of the upload, the listing states: "Nothing is uploaded until you approve." The connector's tools include both `preview_prospect_upload` and `upload_prospects`.